# Design note: skill governance for a Claude Enterprise organization

**Goal.** Distribute approved skills centrally, give the marketing team its own set, and have an owner look at everything that employees contribute to the organization library.

**Plan fit.** Organization-wide skill management, which lets owners provision approved workflows to everyone from one place, is available on Team and Enterprise plans. Limiting skills to specific groups is an Enterprise capability.

**Decision 1: general skills.** These are provisioned through **Organization settings > Plugins & skills**, which gives them to every member.

**Decision 2: marketing skills.** That same route would hand them to the whole company, so the team's 10 skills are bundled into a plugin instead, and the plugin is assigned to the marketing group. People outside the group won't see them.

**Decision 3: employee contributions.** The **Publishing** setting on the "Policy" tab is set explicitly to "Requires review." The default can't be relied on for this goal. An Enterprise organization that hasn't chosen a value starts on "Open" if Skill and plugin security scanning is on or if **Share with organization** was already on, and on "Requires review" in all other cases. An organization that chose a value earlier keeps it. Selecting "Requires review" is the way to review every submission.

**Consequence.** An owner has to approve each submitted skill or plugin before it is published, as well as every later version. Submitters propose how an item is offered, and the approving owner can accept or change that.